**Q: Odd one. Claude's `POST` requests reach our gateway with a token, but its `GET` requests show up with none. It's the same host and the same Claude Tag federated connection. How is that possible?**

Check whether an allowed domain entry also covers that host, including through a wildcard or a `*` entry. An allowed domain attaches no credential. Agent Proxy, which handles Claude's outgoing requests, uses the domain entry instead of the federated connection for the requests the entry allows when the entry applies at a narrower scope, or at the same scope and was added first.

Those requests arrive with no token, or AWS or Google Cloud refuses them for lacking valid credentials, while other kinds of request to the host can still work. Remove the entry or change it so it no longer covers the connection's hosts.